The `stop_details` object describes a safety refusal on the Claude API in structured form. It accompanies a response whose `stop_reason` is `"refusal"` and exposes a `category` and an `explanation`. With the TypeScript SDK, test both the stop reason and the presence of the object before reading either field:

```typescript
if (response.stop_reason === "refusal" && response.stop_details) {
  console.log(`Category: ${response.stop_details.category}`);
  console.log(`Explanation: ${response.stop_details.explanation}`);
}
```